**The Message Bus Pattern in Multi-Agent Systems**

Anthropic's post "Multi-agent coordination patterns," dated April 10, 2026, presents the message bus as an answer to a scaling problem. As the number of agents rises and their interactions grow complex, coordinating them directly becomes difficult to manage. A message bus adds a shared communication layer where agents publish and subscribe to events.

Two primitives carry all interaction: publish and subscribe. Each agent subscribes to the topics it cares about, and a router, the component that decides where messages go, delivers the messages that match. Because delivery depends on subscriptions, a new agent with a new capability can begin receiving relevant work without anyone rewiring the connections that already exist.

Anthropic recommends the pattern for event-driven pipelines that meet two conditions. The workflow emerges from events instead of following a predetermined sequence, and the ecosystem of agents is likely to grow.

The same flexibility has costs. Tracing is harder: when a single alert sets off a cascade of events across five agents, working out what happened takes careful logging and correlation. Debugging such a system is more difficult than following the sequential decisions of an orchestrator, the lead agent that plans and delegates work in the orchestrator-subagent pattern.

Routing accuracy is the second concern. If the router misclassifies an event or drops it, the system fails silently. It handles nothing, yet it never crashes. A router built on a large language model (LLM) offers semantic flexibility, but the post cautions that LLM-based routers bring failure modes of their own.